Cognito Forms is one of the plugins listed in the Claude marketplace, at claude.com/marketplace/plugins/cognito-forms. Its tagline reads "Create forms, analyze submissions, and download files". The listing describes it as a way to create forms and manage form data without leaving Claude, so both the building of a form and the work on its data take place in the same place.